The MagicSchool Connector's listing on the Claude marketplace, titled MagicSchool AI, names one tool under its Tools heading: `import_document_to_resource_library`. No other tool is listed. The connector lets educators save teaching content into their MagicSchool Resource Library, and it is designed to be import-only, meaning it saves new content into MagicSchool and cannot read, search, retrieve or export what is already there.